Homeowners with solar panels use an app whose own lookup tool returns a status page link with an API key embedded in it. Every attempt to open that link with the Claude API's web fetch tool ends in `url_not_allowed`. The tool refuses URLs that appear to contain a credential, such as an API key or password, unless the credential appears in the system prompt or in the text of a user message. Appearing only in a tool result doesn't count.

Two separate checks are at work, and they treat the system prompt differently. For the credential check, the system prompt is an accepted place. For the check on where the URL came from, it isn't: an address found only in the system prompt can't be fetched. Including the complete URL in a user message makes it fetchable.